**I heard Claude allows a 30-second grace period on refresh tokens. So retry middleware is safe as long as it's quick?**

The allowance is narrower than that. In Linked billing (Claude Platform OAuth, beta), each refresh token works once, with a single repeat permitted within 30 seconds. That repeat has one purpose: recovering an answer you lost. A resend more than 30 seconds after first use ends the customer's connection, and you have to link them again. To be sure a used token never goes out late, turn off automatic retries for the refresh request, both in your HTTP client and in any proxy it passes through.